Session outcomes and webhook notifications are hosted Claude Managed Agents features that each need a substitute on a self-hosted server:

- **Session outcomes:** defining one returns a `400` error, so describe the task in a `user.message` event.
- **Webhook notifications:** none are sent, so follow sessions on the event stream and have workers poll for work.